**Q: Before I let agents write to shared memory, I'd like to know whether I have to log their changes myself. Does the platform track them?**

It does. Claude Managed Agents memory stores (beta) record each mutation to a memory as a memory version: an immutable record whose ID has the form `memver_...`. Every change produces one.

The version endpoints let you audit who changed what and when. They also let you inspect an earlier snapshot of a memory or restore it, which you do by writing that version's `content` back. Keep the time limit in mind when deciding whether this replaces your own log: versions are kept for 30 days and might be deleted later, unless you export them through the API.